Hana leads a mobile team that reviews code quickly, and she wants the line-by-line notes from her automated reviewer to appear on the pull request as soon as they are written, without waiting for the run to finish. Her workflow uses Claude Code Action, the GitHub action in `anthropics/claude-code-action`.

Inline comments come from the tool `mcp__github_inline_comment__create_inline_comment`. Passing `confirmed: true` in the call posts the comment immediately. Without that argument, the action holds the comment and classifies it only after the session ends.

Hana asks for the argument in her prompt, with the wording that the action's solutions guide uses in its basic review example:

```yaml
prompt: |
  REPO: ${{ github.repository }}
  PR NUMBER: ${{ github.event.pull_request.number }}

  Use `mcp__github_inline_comment__create_inline_comment` (with `confirmed: true`) to highlight specific code issues.
```

She also lists the tool in `--allowedTools`.